**Writing a typed parser. What JSON comes back after deleting a plugin installation setting?**

The Claude Enterprise Plugins API returns an object whose `type` is `plugin_installation_setting_deleted`. It has no `id`. A setting is addressed by the pair of `plugin_id` and `target`, and the response carries that composite key instead. Removing a group's setting from an organization-owned plugin returns:

```json
{
  "type": "plugin_installation_setting_deleted",
  "plugin_id": "plugin_01Hq3vX8kZcN2mB7pR4tY9wL",
  "target": { "type": "rbac_group", "rbac_group_id": "rbac_group_01F3xQqQzXyWvUtSrQpOnMlK" }
}
```

Model `target` as two variants keyed on its own `type`. A group target has `type` `rbac_group` plus `rbac_group_id`. When you remove the organization-wide setting, `target` is just `{"type": "organization"}`.